Budget season has arrived, and a finance director must decide whether AI spending survives a round of cuts to optional projects. She looks for a large company that faced the same choice. In Anthropic's June 25, 2026 Q&A with Cox Communications, the cable provider's president, Mark Greatrex, said: "We now know we got a 7x ROI on our first year of investment." ROI means return on investment. Greatrex added that Cox had kept up the pace of AI investment even as a lot of its other discretionary development had been trimmed. His explanation was that "the belief in AI has remained because of the results." The 7x figure is Greatrex's own statement and covers Cox's first year of AI investment.